**Q: What's the first Anthropic Go SDK release with the 5.5 Opus and Sonnet models? I assumed they landed together.**

They landed six days apart. Version 1.75.0 of anthropic-sdk-go (2026-09-22) added support for `claude-opus-5-5`, and version 1.76.0 (2026-09-28) added `claude-sonnet-5-5`. A project that wants SDK support for both model IDs should be on 1.76.0 or later.

Each release carried other features too. Version 1.75.0 also added inline tool definitions and MCP tool-list pinning (beta), where MCP is the Model Context Protocol. Version 1.76.0 also added a new thinking type named `between_tools`.